Is a truncation in old code intended, or is it a defect? Does a threshold still reflect current policy? Questions like these remain open even after agents have mined a system's business rules and a second agent has verified each citation, because judging whether a rule is right takes someone who knows the business. The code-modernization plugin for Claude Code, published in anthropics/claude-plugins-official, handles that gap with a dedicated step in which a person decides such rules. That step is the `modernize-review` command.